Developer API keys go by a shorter name inside the Claude Console: they are labeled simply "API key" and listed on the **API keys** page. These are the keys that work with APIs that call Claude, such as Messages, and they aren't Admin API keys. A program holding a Console Admin API key, the credential for managing a Claude Console organization, can manage Developer API keys through the Admin API.